**Where a `uprof_...` ID goes when creating an action URL**

An ID that starts with `uprof_` identifies a user profile in the Claude API's beta user profiles API. When requesting a Verification Portal link from the Create Action URL endpoint, this ID tells the API which profile the action concerns. It travels in the URL path of `POST /v1/user_profiles/{user_profile_id}/action_urls`, between `user_profiles` and `action_urls`, as the string path parameter named `user_profile_id`.